A consultant who knows the GCP example for Claude apps gateway is now helping a client deploy it on AWS. He expects to deploy once with dummy values and fill in the real address afterward.

That habit does not carry over. The AWS Terraform deployment in `examples/gateway/aws/terraform` of anthropics/claude-code has no placeholder first pass, unlike the GCP example, and there are two reasons. First, the gateway config, `gateway.yaml`, is baked into the image. Second, its `public_url` setting is the operator's own internal hostname, which the client chooses up front and for which the client already holds an ACM certificate.

The consultant therefore gets the hostname from the client at the start, writes it into `public_url`, and replaces every other `REPLACE_ME` placeholder in `gateway.yaml` before building the image and applying.